**Where the field list goes in a Python request**

Tomás maintains an app in which tenants report broken things in their apartments. His prompt spends a paragraph spelling out the fields he wants back. With structured outputs, the Claude API feature that makes replies follow a JSON schema, he can drop that paragraph, because the schema already lists the fields. In the Anthropic Python SDK, the schema goes under `format` inside `output_config`:

```python
import anthropic

client = anthropic.Anthropic()

TICKET_SCHEMA = {
    "type": "object",
    "properties": {
        "unit": {"type": "string"},
        "urgent": {"type": "boolean"},
        "summary": {"type": "string"},
    },
    "required": ["unit", "urgent", "summary"],
    "additionalProperties": False,
}


def ask_claude(message, max_tokens):
    return client.messages.create(
        model="claude-opus-5",
        max_tokens=max_tokens,
        messages=[{
            "role": "user",
            "content": f"Write a repair ticket for this message: {message}",
        }],
        output_config={
            "format": {"type": "json_schema", "schema": TICKET_SCHEMA}
        },
    )
```

A finished Claude Opus 5 reply follows this schema. Tomás still checks the response's `stop_reason` before using the JSON, since a reply can be cut off.